Pass, borderline or not yet: a student's practice bar essay receives one of these verdicts under the heading "If this were graded," together with what to fix. Before that line, the feedback gives issues spotted as X of Y, lists missed issues as points left on the table, marks each issue's rule statement accurate, close or wrong, says whether the analysis actually applied the rule, and calls the organization clear or muddled. This layout is the essay feedback template of the bar-prep-questions skill in the law-student plugin of Anthropic's claude-for-legal GitHub repository.